**Usage credits on Claude Team and seat-based Enterprise plans**

On a Claude Team plan or a seat-based Enterprise plan, each member holds a Standard or Premium seat, and the seat comes with an included usage limit. Usage credits pay for work done beyond that limit. With them, a member who runs out of included usage keeps working in Claude, Claude Cowork and Claude Code without interruption instead of being blocked.

Turning the feature on and buying credits belongs to the organization's Owners and Primary Owners. A member has little to do afterward. They use Claude or Claude Code as usual, and when they reach the seat's usage limit and choose to continue, their consumption from that point is tracked and billed. The rate is standard API pricing, and prices and plans are subject to change at Anthropic's discretion.

The feature is optional. An Owner or Primary Owner can disable usage credits completely. In an organization configured that way, the seat's usage limit is a stopping point: members who reach it cannot continue and have to wait until their limits reset.

**The Enterprise exception.** The word "seat-based" matters, because current usage-based Enterprise plans do not use usage credits at all. Credits exist to extend an included allowance, and a usage-based Enterprise plan has no included allowance that could be exhausted. All usage on that plan is billed at API rates starting with the first token. An Enterprise administrator who is considering usage credits should therefore first establish whether the organization's plan is seat-based or usage-based.